A reviewer at an engineering consultancy has narrowed a long list of Claude conversations down to one. She has its identifier and now wants to read the exchange and see which files came up in it.

The request she needs is Get chat messages, part of Anthropic's Compliance API:

```
GET /v1/compliance/apps/chats/{claude_chat_id}/messages
```

She puts the chat's ID in place of `{claude_chat_id}`. The endpoint retrieves two things for that specific chat: its message history and its file metadata. The chat list could not have given her the conversation, because the `ChatListResponse` object contains metadata without messages.

File metadata describes a file. To obtain the binary content of a file referenced in the messages, she makes a separate call to `GET /v1/compliance/apps/chats/files/{claude_file_id}/content`.